Chat explodes whenever a big streamer goes live, and a moderation bot sends each message to the Claude API as a separate call. The bot learns that it has sent too many only when 429 errors begin.

Response headers give it earlier notice. Three of them describe the request rate limit:

- `anthropic-ratelimit-requests-limit` is the maximum number of requests allowed within any rate limit period.
- `anthropic-ratelimit-requests-remaining` is the number of requests left before rate limiting starts.
- `anthropic-ratelimit-requests-reset` is the time, in RFC 3339 format, when the request limit is fully replenished.

The bot can read the remaining count after each call and slow down as it falls. Because the API uses a token bucket algorithm, capacity returns continuously rather than at fixed intervals, so the reset value marks the moment of being full again, not the first moment at which a request can be sent.